# Incident review: the allowlist that stopped filtering

**Summary.** After a team migrated its Messages API integration off the deprecated MCP connector header `mcp-client-2025-04-04`, tools it had meant to exclude became available to Claude. The MCP connector is the beta feature for calling remote Model Context Protocol (MCP) servers from the Messages API.

**What was done correctly.** The engineer switched the header to `mcp-client-2025-11-20` and stripped `tool_configuration` out of the `mcp_servers` entry. The fields `type`, `url`, `name` and `authorization_token` stayed as they were. A new MCPToolset, meaning an object with `"type": "mcp_toolset"`, went into `tools`.

**What went wrong.** The old settings were:

```json
"tool_configuration": {
  "enabled": true,
  "allowed_tools": ["tool1", "tool2"]
}
```

The engineer copied `true` straight into `default_config.enabled` and listed the two tools under `configs`.

**Root cause.** The two MCPToolset fields play different roles. `default_config` establishes the default for the server's tools. `configs` is keyed by tool name and adjusts only the tools it names. With the default at `true`, tools absent from `configs` remained on, and naming `tool1` and `tool2` restricted nothing.

**Fix.** An `allowed_tools` list converts to a default of `false`, whatever the old `enabled` value was, plus one enabling entry per permitted tool:

```json
{
  "type": "mcp_toolset",
  "mcp_server_name": "example-mcp",
  "default_config": {
    "enabled": false
  },
  "configs": {
    "tool1": {
      "enabled": true
    },
    "tool2": {
      "enabled": true
    }
  }
}
```

**Follow-up.** Reviewers now confirm that every former `allowed_tools` server has `default_config.enabled` set to `false`.